**Can I return one multiagent setting to its default without tearing down the whole block?**

Yes. In an update to a Claude Managed Agents (beta) agent, set that one setting to `null` inside the `multiagent` block, and it goes back to its default. This differs from `"multiagent": null`, which clears the entire block.

Read `null` here as "default", not "off". With the `multiagent_20261001` type, dynamic workflows are on by default, so nulling `workflows` turns them on. This Python update does exactly that:

```python
updated_agent = client.beta.agents.update(
    agent.id,
    multiagent={"type": "multiagent_20261001", "workflows": None},
)
```

If the stored block is also `multiagent_20261001`, the settings that the update omits keep their stored values.